A threat analyst has a suspicious subdomain that every scanner reads as an error page, with zero detections. Is it safe to close the ticket? An early test in Anthropic's case study on Doppel suggests otherwise. In June, Doppel ran its investigation agent, then on Claude Sonnet, against just such a subdomain. The agent tried a fabricated subdomain and saw it resolve to the same IP address, and from that it identified wildcard DNS being used to create a separate lure for each victim. It also flagged that the "410 Gone" error page was still loading content, which made it a decoy. Starting from that one URL, the agent mapped a dozen lures aimed at employees of specific companies and identified the single abuse report that would take them all down.